An idle timeout of exactly 10 minutes is too short for a proxy that carries file uploads to a self-hosted Claude Managed Agents server, because the value has to exceed 10 minutes. The proxy should also run with buffering disabled for this traffic. Both settings support large, slow uploads through `POST /v1/files` in the preview Files API.